**The full-screen button in an interactive connector's app**

The full-screen button, where an interactive connector's app has one, gives a document or a dashboard more room inside Claude. An interactive connector is one that displays its service's app in a Claude conversation, and each developer builds their own, so the button may or may not be there. The message box stays on screen in full-screen view, which lets a user keep asking Claude while working.